**I wrote some private held-out cases for my Claude app's eval and ran them on the side. The results are in my run log. That's enough to quote the score, right?**

No. In the `/claude-api hillclimb` loop, which iteratively improves a Claude app against a fixed eval, any number you report has to land in the recorded `vN/` layout, meaning the per-round directory where files such as `results.jsonl` and `summary.json` are kept. A run log is never acceptable as the only home for a reported number.

Privately authored held-out cases get no exemption. The rule covers both the cases and their raw results. Before you quote that score, get the cases and their raw results into the `vN/` layout for the round that they measured.